**Q: Plugin-dev's cross-event example: what does the Stop hook actually do when zero tests were counted?**

It blocks. In the cross-event workflow from the hook-development reference of Anthropic's plugin-dev toolkit for Claude Code, SessionStart and PostToolUse hooks maintain a test counter in `/tmp/test-count-$$`. The Stop hook reads that counter, treating a missing file as 0. When the count is 0, it writes `{"decision": "block", "reason": "No tests were run"}` to stderr and exits with code 2:

```bash
#!/bin/bash
test_count=$(cat /tmp/test-count-$$ 2>/dev/null || echo "0")

if [ "$test_count" -eq 0 ]; then
  echo '{"decision": "block", "reason": "No tests were run"}' >&2
  exit 2
fi
```